**In the Zoom Meeting SDK for Windows, the meeting-wide AI on/off switch lives on the main AI Companion controller, correct?**

Correct. `IMeetingAICompanionController` is the main controller for AI Companion, Zoom's set of AI-powered meeting features, and it provides the global controls, such as turning all AI features on or off. You obtain it from the meeting service, as shown in the partner-built Zoom plugin of Anthropic's knowledge-work-plugins repository:

```cpp
IMeetingAICompanionController* aiCtrl = meetingService->GetMeetingAICompanionController();
```

The same controller also hands out the helpers for individual features, such as Smart Summary and AI Query. Operations that cover every feature at once, like `TurnOffAllAICompanions(deleteAssets)` and `TurnOnAllAICompanions()`, are called on the controller itself.